To let Claude process data, carry out analysis and produce real-time insights in Claude.ai, Anthropic gave it the ability to write JavaScript and then execute it. That ability arrived on October 24, 2024, as a feature built into Claude.ai, and its launch announcement tied it to Claude 3.5 Sonnet's coding and data skills. Anthropic named the feature the analysis tool.